Automation that logs "notifications stopped" as soon as a sign-out succeeds is recording something unconfirmed. Claude removes the member's push-notification registrations (phones, desktop apps, browsers) asynchronously; under a minute is typical, and longer is rare but possible. Success also says nothing about whether the list of browsers that skip two-step verification has been cleared, the step that brings back the second prompt at the next sign-in. Both steps sit outside what a 200 confirms on the Claude Enterprise Admin API's beta `POST /v1/organizations/users/{user_id}/sign_out`.